**Q: Does the Zoom plugin's webhook example pass the whole Zoom meeting object back to whoever called it? I assumed it just proxies the response.**

It doesn't proxy the full object. The example in the Zoom plugin's guide "Retrieve Meeting Details and Subscribe to Events" calls `GET https://api.zoom.us/v2/meetings/{meetingId}` with an `Authorization: Bearer <token>` header, then picks four fields to return to the caller: `id`, `topic`, `start_time` and `join_url`.

```javascript
const response = await axios.get(
  `https://api.zoom.us/v2/meetings/${meetingId}`,
  { headers: { 'Authorization': `Bearer ${token}` } }
);
```

The route handler places those fields under a `meeting` key in its JSON reply:

```javascript
meeting: {
  id: meeting.id,
  topic: meeting.topic,
  start_time: meeting.start_time,
  join_url: meeting.join_url
}
```